# Questions and answers: where Claude Code sessions put their edits

**Can Claude Desktop SSH sessions create git worktrees outside the project?**
Yes, with Claude Desktop v1.44121.0 or later. By default the worktrees go inside the project, in `<project-root>/.claude/worktrees/`. The `worktree.location` setting names a different folder on the remote machine.

**Which file holds it, and what does the value look like?**
Put it in `~/.claude/settings.json` on the remote machine. The value is a string, either an absolute path or one that begins with `~/`:

```json
{
  "worktree": {
    "location": "~/worktrees"
  }
}
```

**Why might Desktop use another folder anyway?**
A **Worktree folder** configured on the SSH connection in Desktop takes precedence over the key. Also, when an organization restricts the folders that sessions may use, Desktop keeps worktrees inside the project.

**Does `location` move the worktrees of background sessions?**
It doesn't. The desktop app alone reads the key. Background sessions, isolated subagents, the `EnterWorktree` tool, and the `--worktree` flag all ignore it.

**What controls the edits of a background session, then?**
The `worktree.bgIsolation` setting does. At its default of `"worktree"`, Claude Code blocks `Edit` and `Write` under the session's current directory in the main checkout, and the block lasts until the session calls `EnterWorktree`.

**Does that block cover a session that I backgrounded with `←` or `/background`?**
No. A session moved to the background either way edits files in place, whatever `bgIsolation` holds.

**What happens in a directory that isn't a git repository?**
There, a failing `WorktreeCreate` hook lifts the block, which lets the background session edit the working directory in place.